The simplest way to flag outliers is by percentile, marking anything below the 0.01 quantile or above the 0.99 quantile:

```python
outliers = df[(df['value'] < df['value'].quantile(0.01)) |
              (df['value'] > df['value'].quantile(0.99))]
```

Normally distributed data can use z-scores, flagging values more than 3 standard deviations from the mean. For robustness to non-normal distributions, the IQR method flags values below Q1 - 1.5 * IQR or above Q3 + 1.5 * IQR, where Q1 and Q3 are the 0.25 and 0.75 quantiles and IQR is Q3 - Q1. All three appear in the statistical-analysis skill of Anthropic's Data Analyst plugin.